The "Who's using this?" question in the ai-governance-legal cold-start interview, the plugin's setup conversation in Anthropic's claude-for-legal repository, asks who will use the plugin day to day. It offers three answers. Option 1 is a lawyer or legal professional: an attorney, a paralegal, or legal ops working under attorney oversight. Option 2 is a non-lawyer with attorney access, such as a founder, business lead, contracts manager, HR or procurement, who has an in-house or outside attorney to consult. Option 3 is a non-lawyer without regular attorney access, handling the work alone.